Absorption by a larger company and subsidiary status are the reasons three AI names are barred as starter companies for funding searches. Alphabet's subsidiary DeepMind raises no rounds independently. Amazon largely absorbed Adept AI in 2024, and Microsoft took in the core team of Inflection AI in March 2024, so these two show past rounds and nothing new. That account, and the instruction "do not use as seeds", appear in `sector-seeds.md` of the S&P Global plugin's funding-digest skill.